**Fifteen minutes of monitoring during a rollout**

Watching error rates and latency for 15 minutes is the fourth of five listed rollout steps. Ahead of it come deploying to staging and verifying there, running smoke tests, and deploying to production, as a canary if one is available. After it comes verifying key user flows. This five-item list is the Deploy section of the checklist template that Anthropic's `/deploy-checklist` skill defines, in the Engineering plugin of the knowledge-work-plugins GitHub repository.